Seven days, dropping to three on a rate-limit retry, is the span used when querying PayPal for recent payments, since wider windows set off PayPal's 429 errors. All other sources are checked over 14 days. Whenever the short window was used for PayPal, the summary must state that. These windows belong to the check for recently paid invoices in the invoice-chase skill, which ships in Anthropic's Small Business plugin.